**Critical-path removal approval is a permission gate**

Claude Code's approval requirement for critical-path removals applies in the `default` permission mode to `rm` and `rmdir` commands recognized as removing the working directory or another critical path. It is a permission gate, not a sandbox. Under the sandbox's auto-allow mode, some such removals in inline scripts even run without that approval. Operators who need to control what the agent can write should use filesystem controls.